# What the MCP calculator tests check

Among the tests of the Claude Agent SDK for Python (repository anthropics/claude-agent-sdk-python), those under `e2e-tests/` are end-to-end tests: they call the actual Claude API in order to confirm that the SDK works in real-world use. The directory's README describes one file in detail, `test_mcp_calculator.py`, which exercises the integration with MCP, the Model Context Protocol, through a set of calculator tools.

Four of its six tests concern a single operation. `test_basic_addition` verifies that the add tool executes correctly, `test_division` covers division with decimal results, `test_square_root` validates square root calculations, and `test_power` deals with exponentiation. The fifth, `test_multi_step_calculation`, verifies that multiple tools can be used in sequence. The sixth, `test_tool_permissions_enforced`, ensures that the permission system works correctly.

Whatever its topic, each of these tests validates the same four points. First, the tools must actually be called, and the evidence is a `ToolUseBlock` present in the response. Second, the inputs given to the tools must be correct. Third, the expected results must come back. Fourth, the permission system must be enforced.

Permissions also appear in the README's troubleshooting advice. When a run produces permission denied errors, it recommends two checks: that the `allowed_tools` parameter includes the necessary MCP tools, and that the tool names follow the expected format. Its example of that format is `mcp__calc__add`.